The Fax.Plus plugin, which lets people send and receive faxes from Claude, lists six tools for users, members, numbers and tokens. For users there is `get-user`. Members have two tools, `list-members` and `get-member-details`, and numbers also have two, `list-numbers` and `get-number`. The remaining tool, `get-token-info`, covers tokens. These names appear in the plugin's Claude marketplace listing.